A project administrator at a building firm must send a safety report in company branding every week and would like anyone on the team to produce it without starting from scratch. Presien's setup addresses this. The company gives end users starter instructions and pre-built Skills, which they add to their own Claude Project connected to Presien's MCP server, the link to Presien's data and tools. Users of Presien's /loop platform also get pre-built agents. Interactions are contextualized to the customer's fleet, sites and risk thresholds. CEO Mark Richards said: "Skills let us build repeatable workflows, like generating a branded safety report or drafting a site escalation, that anyone on the team can trigger in seconds."